An engineering manager, Lucía, has developers who like letting Claude Code work without stopping for approval. She asks what happens if a file in some repository contains planted instructions and nobody is watching.

The HIPAA settings example README in the anthropics/claude-code repository answers directly. In Claude Code's auto mode, a classifier reviews each action in place of a person, so an injected instruction that the classifier allows runs without anyone approving it. The README offers two responses for an organization deploying its example `settings-hipaa.json`. One is to keep the `sandbox` block if developers use auto mode; that block starts the Bash commands Claude runs inside the sandbox and lets only managed settings list the hosts they reach. The other is to remove auto mode by setting `disableAutoMode` to `"disable"`. Lucía's team wants auto mode, so she leaves the `sandbox` block in.